Three executors power a vineyard-management suite: Claude Haiku 5.5 sorts sensor alerts, Claude Sonnet 5.6 writes harvest plans, and Claude Opus 4.8 handles long forecasts. The team wanted one stronger model, Claude Opus 5.6, to coach all three, then learned that their workspace doesn't meet its data retention requirement.

In the beta advisor tool, the executor generates the response and consults an advisor model for a plan. Claude Opus 5.6 is a Covered Model, which needs 30-day data retention even as advisor, unless the organization qualifies to use it with zero data retention. Otherwise the request fails. Claude Opus 5.5 is the replacement. It isn't a Covered Model, and it can advise the same executors as Claude Opus 5.6. On the Messages API, the team sets the `model` field in each `advisor_20260301` tool definition to `claude-opus-5-5` and leaves the three executors unchanged.